Behind a load balancer, Diego's bug-tracking tool forgets things. A user picks "Duplicate" on one machine, the follow-up answer lands on another, and the first choice is gone.

Model Context Protocol SEP-2322 (Multi Round-Trip Requests, Final, created 2026-02-03) fixes this with `requestState`, a string that the server hands to the client and gets back on the next retry. When Diego's server asks its second question, it encodes the earlier answer into that string, so the answer is available whichever instance handles the retry. In the SEP's multi-round example, the client's next `tools/call` repeats the tool name and arguments, puts only the new answer in `inputResponses`, and echoes the state:

```json
"inputResponses": {
  "duplicate_of": {
    "action": "accept",
    "content": { "duplicateOfId": 4301 }
  }
},
"requestState": "eyJyZXNvbHV0aW9uIjoiRHVwbGljYXRlIn0..."
```

Clients must treat `requestState` as opaque, and it affects only the next retry of that request, never parallel ones. Later protocol revisions appear in the current MCP specification.